Dana runs marketing alone at a regional bakery chain. She has a seasonal menu to announce with an article, a message to subscribers and a few posts, and she needs to know when to start each one.

The `campaign-plan` skill in Anthropic's marketing plugin (GitHub repository anthropics/knowledge-work-plugins) has production timeline benchmarks for this. A blog post takes 3-5 business days, covering research, draft, review and publish. An email campaign takes 2-3 business days for copy, design, test and send. Social media posts take 1-2 business days to draft, design and schedule.

These lead times matter because the skill's calendar process starts with milestones and then works backward, asking what needs to be live and when. Counting back from her menu date, Dana starts the blog post first, the email next and the social posts last.